The operations director at a medical research centre is sceptical that an AI assistant belongs anywhere outside the coding team. She asks whether any comparable institute has rolled one out beyond its programmers. Anthropic's customer Q&A about the Garvan Institute of Medical Research, a leading Australian biomedical institute, reports that Garvan adopted Claude institute-wide, across research, operations and administration. On the technical side, the same Q&A says more than 20 of Garvan's software engineers and data scientists were actively using agentic development tools. So the example covers both groups she is thinking about: the engineers and data scientists who write code, and the operational and administrative staff who keep an institute running. These figures are Anthropic's account of Garvan's adoption.